**Giving colleagues a process you saved in Claude**

Suppose a few named colleagues, or your whole organization, should run the steps you saved in Claude as a skill. You can pick specific people, and where the admin permits it you can publish organization-wide. A colleague you've shared with has one thing to do first, which is to switch the skill on ahead of first use. All of this falls under skill sharing, which requires a Team or Enterprise plan and doesn't apply when the organization has it off.